"Ask a chatbot for ten facts about bridges and paste them here." An architecture tutor wrote that prompt as homework, and her students treated it as busywork. No practicing architect works that way, and the students could tell.

What the task lacks is authenticity, one of three assignment design principles in Claude Academy's Teaching AI Fluency course. In the lesson "Designing assignments for AI Fluency," authenticity means creating assignments that mirror real-world AI collaboration. The lesson's "Assignment Architecture" exercise shows how to get there: the educator works with an AI to ensure the assignment mirrors real-world AI collaboration in their own field, and builds in genuine problems where AI partnership adds value. For this tutor, that means replacing the fact list with a real architectural problem, one where working with an AI contributes something useful to the student's solution.